A subagent's final reply to the primary thread is held until the subagent's turn ends in a Claude Managed Agents (beta) session with async tools. The subagent is still able to send a message sooner. It can also read a script's output and then wait without replying to the primary thread. In that case the server can remind it once to reply, and the reminder adds a model request.